A student intern has connected her Atlassian account to Claude Code and now stares at an empty prompt, unsure what to ask. She is using Atlassian Teamwork Graph CLI, the plugin that links Claude Code in the terminal or desktop to Jira, Confluence, Bitbucket and more, and she has already run `/twg-setup`. The plugin's listing suggests five starting prompts, written in ordinary language:

- "Draft a Jira issue from this PR and link it to the epic"
- "What are my open Jira issues?"
- "Summarize the work I did this week"
- "Find the Confluence page related to this feature"
- "Create a Bitbucket PR for my current branch"

Some of these look things up, while others create a Jira issue or a Bitbucket pull request. She begins with the question about open Jira issues to see her assigned work.